# Runbook: telling apart the ways a `"titles"` request fails

On the Claude Messages API, setting `thinking.display` to `"titles"` asks for thinking titles: brief status lines, streamed during reasoning, that say what Claude is working on. The feature is in beta. When a service that uses it misbehaves, start by checking whether the API returned an error, then inspect the request.

**Branch A: a 400 error, and the request carried no beta.** Every request that uses `"titles"` has to send `thinking-display-titles-2026-12-01`. Leaving it off produces a 400 error. Add the beta and retry.

**Branch B: a 400 error, and the beta was sent.** Two conditions can explain this.

1. *The organization is HIPAA-enabled.* Thinking titles aren't eligible for HIPAA readiness, so any request from such an organization that includes the header returns a 400 error. Switching the display value alone is not enough, because the header itself triggers the error. Remove the header and also pick a `thinking.display` value other than `"titles"`.
2. *The call went to the `bedrock-runtime` endpoint of Amazon Bedrock with a Claude 4.6 or earlier model.* Those models might refuse the header with a 400 error. If they do, drop the header and use a different display value.

**Branch C: no error and no titles.** Look at whether the request streamed. Titles need a streamed request, and when a request can't get them, as with a non-streaming call, the API handles `"titles"` as if it were `"omitted"`. Change the call to stream. If it already streams, keep in mind that a thinking block can legitimately contain no titles.

Branches A and B call for opposite fixes. One adds the header and the other removes it, so confirm what was actually sent before editing anything.